An `accepted` Specification Enhancement Proposal (SEP) in the Model Context Protocol (MCP) project still has work ahead. The author adds to the same PR the specification prose, the `schema.ts` changes with regenerated output, a changelog entry, and any required documentation edits. The reference implementation is completed where it lives: an SDK branch, a fork or a standalone repository. For a Standards Track SEP with observable protocol behavior, the conformance scenario and `sep-NNNN.yaml` are merged. SDK implementations are not required for Final.